**Why a repository can't set plugin option values in Claude Code**

A cloned repository must not control the values that Claude Code substitutes into a plugin's hook, MCP, and LSP configurations. For that reason, plugin option values written in a project's `.claude/settings.json` or `.claude/settings.local.json` have no effect, since Claude Code ignores them there. Only user settings and organization-deployed managed settings can supply them. The key under this restriction is `pluginConfigs`, which has no value until something sets it.